**Tool results and the input-token budget in Claude API agents**

Every tool call leaves two blocks in a Claude API conversation. The `tool_use` block records the request and its input, and the `tool_result` block holds what came back. A result does not stop costing tokens once the agent has read it. It counts toward the input-token budget on each later turn, long after the agent has moved to other work. For tools that can be called again, such as file reads, API queries and search, keeping the verbatim output is often needless, because a repeat call restores it.

Tool-result clearing acts on this observation. Old `tool_result` blocks are replaced by a brief placeholder string, and the `tool_use` block before each one stays. The model therefore keeps a record of which calls it made and with what input, minus the bulky body.

No model call is involved. Clearing is a mechanical change to the message list with zero inference cost, which makes it cheaper than the other two context-engineering primitives: compaction (summarizing the window) and memory (notes in persistent external storage).

The mechanism fits in roughly 15 lines of Python: walk the message list, locate the `tool_result` blocks, and substitute a placeholder in all but the most recent few. In one demonstration with three file reads and only the newest result kept, the message list fell from about 128,740 to about 43,060 tokens, a 67% reduction. A version that small has gaps, however. It lacks token counting and automatic triggering, correct `tool_use`/`tool_result` pairing invariants, per-tool exclusions, and model-side awareness of the clearing. The first-party version is the `clear_tool_uses_20250919` context edit, used with the `context-management-2025-06-27` beta.